**Worked Example: A Support Shift with Zendesk MCP Bridge**

Consider a support agent who uses Zendesk MCP Bridge, the Claude plugin for Zendesk tickets, over one working day. The scenario is illustrative, and each step is a capability that the plugin's marketplace listing describes.

At the start of the shift, the agent asks Claude to prioritize the tickets assigned to them. One ticket stands out, so the agent has Claude investigate its conversation and history. Claude is then asked to draft a reply to the customer and an internal note for colleagues, and both drafts go to approval. A controlled update to the ticket follows.

In the afternoon, many tickets need the same cleanup. The agent previews this bulk maintenance before applying it. The day closes with a support summary built from live ticket data.

The plugin's tool list contains three tools named for tickets:

- `C_tickets_createTicket`
- `C_tickets_getTicketById`
- `C_tickets_updateTicket`

Alongside them are `C_users_getUserById` and `C_incidents_list_active_incidents`, named for users and active incidents.

Eight further tools are named for listing other Zendesk data, and they share the prefix `C_zendesk-public-api_`:

- `C_zendesk-public-api_list_groups`
- `C_zendesk-public-api_list_macros`
- `C_zendesk-public-api_list_organizations`
- `C_zendesk-public-api_list_queues`
- `C_zendesk-public-api_list_requests`
- `C_zendesk-public-api_list_satisfaction_ratings`
- `C_zendesk-public-api_list_search_results`
- `C_zendesk-public-api_list_slapolicies`